**I'd like to stop clicking through the UI. How do I generate a TRES Finance report from code?**

The tres-report-advisor skill in the TRES Finance plugin for Claude Code describes a three-step flow through the TRES MCP GraphQL API.

1. Call `availableReportTypes`. This confirms the report exists and returns its `exportType` and `entitiesType`.
2. Call the export mutation that matches the `entitiesType`: `organizationBalance`, `transaction` or `internalAccount`.
3. Poll the `report` query until `status=DONE`, then use the `link` field.

The first call comes first because the `entitiesType` it returns determines which mutation to run in step two.